The welcome screen of a trivia game greets some players as "Hi, undefined." The game uses Claude accounts for login, and the developer assumed that a name and an address always come back.

In signing in with Claude, a Beta Service, both claims in the ID token (the signed JWT describing the person) are conditional. `email`, the address on the person's Claude account, is present only when the authorization request includes the `email` scope. `name`, the full name on the account, needs the `profile` scope and also needs the account to have a name. Both scopes require `openid`.

To ask for both, the game sends:

```
scope: openid email profile
```

Even with `profile` requested, an account without a name yields no `name` claim, so the greeting needs a fallback such as asking for a display name.